Noor left Claude Code running in a container in `bypassPermissions` mode and came back to find it waiting on her. Claude had a question for her, and later a file upload through a connector also needed her approval.

Several actions are never auto-approved by any Claude Code permission mode, `bypassPermissions` included:

- Tools that require user interaction: the built-in `AskUserQuestion` tool and MCP tools marked `requiresUserInteraction`
- The first file transfer from your computer to each supporting connector other than Google Drive, Gmail, and Microsoft 365
- The cross-session messaging safeguards
- Subscriptions to MCP events

Noor's two stops match the first two items, so a different mode wouldn't have avoided them. A `PermissionRequest` hook or a mod can approve some of the actions that no mode auto-approves.